# Remote video and remote screen share compared in the Zoom Video SDK for Windows

Showing another participant's camera and showing that participant's screen share both involve a canvas, the `IZoomVideoSDKCanvas` object through which the SDK draws into an app's window. According to the singleton hierarchy guide in the Zoom plugin of Anthropic's knowledge-work-plugins repository, the two are reached in different ways, and the guide flags the difference as critical.

| | Remote video | Remote screen share |
|---|---|---|
| Callback | `onUserVideoStatusChanged` | `onUserShareStatusChanged` |
| Starting object | The user | The `IZoomVideoSDKShareAction` passed to the callback |
| Condition for subscribing | `getVideoStatus().isOn` is true | Status is `ZoomVideoSDKShareStatus_Start` or `ZoomVideoSDKShareStatus_Resume` |
| Canvas getter | `user->GetVideoCanvas()` | `pShareAction->getShareCanvas()` |

For video, the app walks the callback's user list and subscribes only to those whose video is on:

```cpp
for (auto user : userList) {
    if (user->GetVideoPipe()->getVideoStatus().isOn) {
        user->GetVideoCanvas()->subscribeWithView(hwnd, ...);
    }
}
```

Carrying that habit over to sharing fails: `user->GetShareCanvas()->subscribeWithView(hwnd, ...)` does not work for a remote share. The share action stands for one specific share stream. It is valid only within the callback context, and no route through user objects leads to it.

With the share action in hand and a start or resume status, the app picks one of two rendering styles. The Canvas API lets the SDK render, and the Raw Data Pipe hands frames to a delegate so that the app renders them itself.

```cpp
// Canvas API (SDK-rendered)
pShareAction->getShareCanvas()->subscribeWithView(shareHwnd, ZoomVideoSDKVideoAspect_Original);

// OR Raw Data Pipe (self-rendered)
pShareAction->getSharePipe()->subscribe(ZoomVideoSDKResolution_720P, myDelegate);
```